**My notes say "ZDR workspace = no customer key." A colleague's workspace is ZDR and has one. Which of us is wrong?**

Your notes are too broad. On Claude Platform, both legacy zero data retention (Legacy ZDR) and Enterprise Frontier Safeguards (EFS) are zero data retention (ZDR), and they differ on customer-managed encryption keys (CMEK). A Legacy ZDR workspace can't have a key. A workspace using EFS can, which fits what your colleague describes. With EFS, the workspace's Sealed Safety Data is written to storage that the customer owns, and an attached key encrypts that data before it is written. EFS is in beta. A corrected note would read: "Legacy ZDR workspace, no key; EFS workspace, key allowed."